The PubMatic MCP (Model Context Protocol) connector for Claude does not give every user the same set of tools. Its available tools depend on the user's PubMatic account type, and it shows only the tools that the authenticated account is entitled to. The account types named in its Claude marketplace listing are Publisher, Buyer or Activate Advertiser, and Demand Partner. Creating sites and ad tags, for instance, is marked as a Publisher capability.